Three rounds of savings on an auction-lot description writer went through without a complaint from sellers: prompt caching, tighter inputs, and batch processing for overnight jobs. Encouraged, the developer lines up less reasoning and a cheaper model for the same quick treatment.

Those next steps are a different kind of lever. In the ordered list of Claude API cost levers, the free wins lower spend without lowering output quality. Effort and budgets are the first tradeoffs, and from that point on, through model choice and multi-model architectures, every lever trades capability for cost. Overshooting costs quality.

So she applies one change at a time, measures it on the project's eval as cost per completed task, and keeps or reverts it. The first change is a sweep of `output_config.effort`, which scales thinking and tool-call depth, provided the model exposes an effort parameter. The model swap waits.